**Recipe: seed a formatting rule, check it, then correct it safely**

*Goal:* give a coding agent on Claude Managed Agents a formatting preference through a memory store (beta), and later change that preference while sessions may be writing to the same store. The code uses the Python SDK, and `store` is an existing memory store.

*Step 1: seed the rule.* Pass the store ID, a `path` and the `content`.

```python
mem = client.beta.memory_stores.memories.create(
    store.id,
    path="/preferences/formatting.md",
    content="Always use tabs, not spaces.",
)
```

Running create again will not replace this text, because create does not overwrite. Later edits go through `update()`.

*Step 2: see what the memory says now.*

```python
retrieved = client.beta.memory_stores.memories.retrieve(
    mem.id,
    memory_store_id=store.id,
)
print(retrieved.content)
```

The output is always the newest version. To see earlier wording, use the version endpoints, which return the retained history.

*Step 3: send the correction with a precondition.*

```python
client.beta.memory_stores.memories.update(
    memory_id=mem.id,
    memory_store_id=store.id,
    content="CORRECTED: Always use 2-space indentation.",
    precondition={"type": "content_sha256", "content_sha256": mem.content_sha256},
)
```

The `precondition` object has two keys: `type`, set to `"content_sha256"`, and `content_sha256`, holding the hash from the memory object. This technique is called optimistic concurrency. The update is applied only if the hash of the stored content still matches the hash you sent, which keeps you from overwriting a concurrent write.

*Step 4: handle a mismatch.* If a session edited the rule after `mem` was obtained, the hashes differ and your correction is not applied. Read the memory again, decide what the correction should be given the fresh text, and retry against that state.